Short on hardware, the developer of a campground reservation system wonders whether she must stand up a second tool server just to obtain a token meant for a different recipient. Her agents run in a self-hosted Claude Managed Agents deployment, and a Keycloak realm accepts the workload authorization grants it signs for her single MCP server.

One configuration change covers the test with another audience. Each client scope in the realm has an **Audience** mapper holding the MCP server's URL in **Included Custom Audience**. She changes that URL in every scope's mapper, and then has the test agent call a tool, using a new session and a vault credential with every scope. The session's deployment log must have `did not accept`.

Afterward she undoes the change and confirms that the same call works. This change can stop any agent, so reruns after an upgrade happen while no agent works.